# Content brief: status lines in a trip planner on Claude Sonnet 5.6

**Product:** a trip planner that calls Claude Sonnet 5.6 through the Claude Messages API, with a custom `get_weather` tool.

**What the user sees.** Before calling a tool, Claude models often say what they are about to do. A question about the weather and time in San Francisco might draw the sentence "I'll help you check the current weather and time in San Francisco." We display this text because it lets travelers follow what the assistant is doing.

**Where writers can steer it.** Two levers guide the style and content of these lines: the system prompt, and `<examples>` placed in the prompt. Our draft uses both:

```text
Before using a tool, write one short sentence that names the city.

<examples>
Checking the forecast for Lisbon.
Looking up conditions in Osaka now.
</examples>
```

**What engineers should expect.** Guidance influences the wording without fixing it. The front end renders the line as regular assistant text and never parses it for a city name or a trigger phrase.

**Which `tool_choice` applies.** This parameter controls whether Claude calls a tool. Claude Sonnet 5.6 returns a 400 error for the forcing types `any` and `tool`, so the planner stays on `auto`. Every model accepts `auto`, and it gives Claude room to think or explain before a call.

**When a screen needs more certainty.** Still on `auto`, pick by goal:

- Ask for `get_weather` in a `user` message when that tool is wanted, knowing the call might not happen.
- Turn on strict tool use when tool inputs must match the schema.
- Use structured outputs when the response needs a fixed JSON shape.